**Copied a credit token from a log line, and the API rejects it**

*I'm reproducing a retry by hand. I pasted the Claude fallback credit token from our log viewer, which sometimes clips long values.*

Clipping would explain it. With fallback credit (beta, header `fallback-credit-2026-07-01`), a refusal can include a token that you send along when you retry on another model. Any change to that value, including losing its tail, produces this 400 `invalid_request_error`:

```text
fallback_credit_token: invalid or malformed
```

Take the token from the refusal response itself and send it exactly as you received it. If the clipped copy is all you have left, retry without a token. Hand reproduction also has a clock on it: a token expires after 5 minutes, which returns a different error, `has expired; retry without it`.